**Q: We run our own token broker that mints credentials for model access. What does it have to enforce under CVP Specialized Access?**

Red Team Access and Specialized Access in Anthropic's Cyber Verification Program (CVP) set the same rules for credentials issued by a customer's own systems:

- They must expire within 12 hours.
- For people, they may be issued only after phishing-resistant multi-factor authentication, meaning a FIDO2/WebAuthn security key, a passkey, or a smartcard/PIV.
- For services, they may be issued only after a verified workload identity.
- They must leave no static credential on endpoints, in source code, or in shared stores.

The broker's own secrets are covered as well. Keys and secrets that can issue model credentials must be kept in a secrets manager or key management service with access logging.